An Owner on a Team or Enterprise plan can cut off every existing public link to the organization's artifacts, the web pages published from Claude Code sessions, without altering who each artifact is shared with. The block lasts only while the setting is off, and the old links resume working once it is switched on again. The setting is **External sharing**, under the **Artifacts** toggle in **Organization settings > Artifacts** on claude.ai.